**Where did Claude Design go? Is it still a separate product?**

Claude Design is now part of Claude itself. Anthropic's claude.com changelog announced on December 1, 2026, in an entry titled "Claude Design has moved into Claude," that it lives inside Claude as an artifact type. The entry states that this applies on every plan. Claude Design also had a standalone site at claude.ai/design, and the same entry says that site closes on December 14, 2026. Anyone with projects still stored there should move them into Claude or download them before that date.